Conversations in a marketplace's shopping assistant grow long with search responses, and the developer who maintains it also adds procedure instructions to the system prompt whenever the agent needs them. He wants that material reused from cache.

Anthropic's commerce agents guide (September 2, 2026) gives two implementation details for prompt caching, which reuses the matching start of an earlier request. First, skills, the procedures an agent learns as needed, should be loaded as tool results rather than appended to the system prompt. The skill body then lands in the conversation prefix and is cached along with it.

Second, breakpoints should roll forward. A request allows a limited number of these cache markers, so he moves the newest one to the end of each user turn. Each round then reads the accumulated history from cache, including long tool results such as search responses.